An accountant named Sunita automates month-end reports in Python and wants to add a Claude agent, but she is unsure what to install and whether she must ask for the newest release. The Python Claude Agent SDK is published on PyPI as `claude-agent-sdk`. The `/new-sdk-app` command, from the agent-sdk-dev plugin in Anthropic's claude-plugins-official repository, installs it with:

```bash
pip install claude-agent-sdk
```

She does not need to add a version, because pip installs the latest one by default. To confirm what was installed, the command has Claude run the following afterward, and Sunita can run it too:

```bash
pip show claude-agent-sdk
```

The package page is https://pypi.org/project/claude-agent-sdk/, which is where the command points Claude to find the latest Python version before installing.